The page looks current, yet a production planner notices a hole in the trend for one date. One cause covered by the Claude for Manufacturing plugin's live-dashboard rules is a record write that failed after a successful publish. In that case the page is updated but its history, the keyed records in the artifact's database, is not.

The rules tell the skill to report both halves in the run where it happens, in words like these: *"Updated the dashboard; the record for 2026-08-31 was not stored, so the trend will show a gap for that day until this day is re-run."* The planner can check that run's output for the sentence. If it is there, the remedy is to re-run that production day, which writes the missing record under its key.